The backend of a freight-tracking dashboard sends shipment notes to Claude for summaries, and each call comes back with a 403. The error type is `permission_error`, and the message names `sts:TagGetWebIdentityToken`. The developer had already granted the service's role `aws-external-anthropic:CreateInference` on the workspace and assumed that was enough.

On Claude Platform on AWS, permission to call the API takes three IAM actions. `aws-external-anthropic:CreateInference` is granted on the workspace, and two STS actions accompany it: `sts:GetWebIdentityToken` and `sts:TagGetWebIdentityToken`. When a 403 `permission_error` mentions either STS action, the fix is to grant both of them, even though only one appears in the text. The error message also identifies an IAM principal, and that principal is the one that should receive the two grants.